**First time doing this. Our cloud admin ran the setup from Anthropic's portal and I clicked "I've granted access." How do I finish, and how will I know it worked?**

If you are linking an AWS account or a Google Cloud project, Anthropic's Verification Portal can first ask what the account is used for. After that, finish the link this way:

1. Click **Verify**.
2. When the portal says that the account is linked, follow any further prompts.
3. Click **Done**.

**Done** opens the account's page in the portal. The link succeeded if the status there reads **Linked**. For a different status or an error, look up the fix in the Linked cloud accounts troubleshooting guide.